Marco, a site reliability engineer, keeps an Admin API key in his secrets manager for organization housekeeping scripts. He plans to reuse it in a new script that inventories the bot identities in his company's Anthropic organization.

That key is the wrong credential for this job. The Claude API's List Service Accounts endpoint, `GET /v1/organizations/service_accounts`, does not accept Admin API keys. It requires an OAuth access token that has the `org:admin` scope.

Marco can get such a token by running `ant auth login --scope org:admin`, or through a workload identity federation rule. He then sends the token in the `Authorization: Bearer` header. Even if his script stores the value in a variable named `ANTHROPIC_API_KEY`, the content of that variable must be the `org:admin` OAuth token for this call.